How low can a local newsroom's article-tagging service go before its tags get worse? Its developer has an eval of labeled stories and wants an orderly way down instead of guessing at Claude models.

The stepping-down method moves one notch at a time, always against the eval:

1. Sweep effort on the current Claude model first.
2. If `low` passes the eval, drop one model tier, after confirming which parameters and effort levels that tier supports, including the `thinking` configuration the code sends.
3. Reset effort to the new tier's default and sweep downward again. A tier without `effort` support is evaluated at its single default only.

A step that saves money and gives back accuracy gets reverted. When no cheaper tier remains, model selection has no more savings to offer, and the developer should report that plainly without inventing another step.